Monitoring for a tabletop-game rules assistant samples only the requests on which the routed model changes to an older one. Those samples show `model_binding_mismatch` and nothing worse, yet players hit errors a turn later, back on Claude Fable 5.1.

The samples miss a delayed preserved-thinking failure. If a request moves down to a model that cannot read the earlier `thinking` blocks and also edits earlier content, the Claude API drops the blocks before testing them for edits. The edit surfaces when the conversation returns to Claude Fable 5.1, as an ordinary prefix break, meaning the history before a block no longer matches. What the developer sees depends on `prefix_mismatch_behavior`: a 400 in `"error"` mode, or `prefix_binding_mismatch` in `"drop_block"` mode.

The monitoring should scan and measure every turn of a mixed-model conversation, not only the turn where the switch happened.